Labeling a finished stream with the model from its opening event goes wrong when a refusal came midway and another model completed the reply. With the Claude API's server-side fallback beta, that opening event, `message_start`, reflects the first attempt, and so do the values that originate in it: `usage.speed`, `usage.service_tier` and `usage.inference_geo`. Two later places give the model that actually answered. One is the final `message_delta`, through its `fallback_message` entry. The other is the last `fallback` block, through `to.model`.